**"Continue with email" in the Claude Console**

"Continue with email" is the Claude Console login option for people who prefer to sign in with an email address. You type the address into the email field and click the button. The Console then sends a message whose subject line is "Secure link to log in to Claude Console," and that message contains a login link for your Console account.